A new quality engineer at a machine shop has just been told that parts from last night's run are out of tolerance. She wants to send people to pull stock off the shelves right away, but she does not know how much stock they should be looking for.

The `ncr-writeup` skill in Anthropic's Claude for Manufacturing plugin, which writes nonconformance reports (NCRs), handles this in two steps that must happen in order. Scope comes first: working out how many parts are actually suspect. Containment comes second: finding where those parts physically are and stopping them. The order matters because the scope decides how many parts containment has to go and find, so she settles the suspect quantity first and then sends people out with that figure.